`read_page` output in Claude's browser use tool is text in which every element carries a reference. The executor, the part of your application that drives the browser, produces it. For a call with input `{"filter": "interactive"}`, the returned text can read:

```text
link "Documentation" [ref_1]
link "Getting started" [ref_2]
textbox "Search docs" [ref_3]
button "Search" [ref_4]
link "Pricing" [ref_5]
```